Timing only the last request of a Claude API agent understates what the user sat through. An agent that makes six calls and runs tools between them keeps its user waiting for all six calls and for each gap in between, and that whole-task span is the wait that matters. The underlying measure, how long until the response is complete, goes by the name time to finish, and is sometimes called TTLT.